A plan explained before any action, more tool calls, a detailed summary of changes and fuller code comments are what a tool-using Claude agent might produce when allowed to spend more tokens. With less to spend, it tends toward the opposite: operations merged together, fewer calls overall, no preamble and a terse confirmation at the end. Both the calls and the surrounding text respond to the same control, the effort parameter, which is set with `output_config.effort` in a Messages API request.